Workspaces in the Anthropic API Console support granular spend limits. A Workspace is a unique environment for organizing resources, and a developer can implement a monthly spend limit on a per-workspace basis. According to Anthropic's announcement of September 10, 2024, this gives developers fine-grained control over their API usage costs when they manage multiple Claude deployments.